**Decision Guide: Does the Trainual Plugin for Claude Fit the Need?**

Three checks help a company that uses Trainual decide whether the Trainual plugin on the Claude marketplace suits a given job.

**Is the information in Trainual?** The plugin links Claude to Trainual so that users can search their company's training, operations, and performance data. Its marketplace listing says the connection yields answers grounded in how the company actually works across Training, Operations, and Performance.

**Is the job a listed use?** Searching processes, policies, and role responsibilities is one listed use, and seeing who has completed their training is another. The plugin's 15 tool names show the range of material involved:

- People and roles: `fetch_users`, `fetch_groups`, `fetch_responsibilities`, `fetch_profile_documents`
- Curriculums: `fetch_curriculums`, `fetch_curriculum_assignments`
- Goals and scorecards: `fetch_goals`, `fetch_scorecards`
- Meetings: `fetch_meetings`, `fetch_meeting_items`, `fetch_meeting_transcripts`
- Updates: `fetch_update_assignments`, `fetch_update_templates`
- Other: `fetch_softwares`, `search_content`

These groupings go by name alone; the listing itself presents the tools as a single alphabetical list. Every name starts with `fetch_` or `search_`.

**Does the person asking have the right permissions?** The listing states that access follows the user's Trainual permissions. Someone who wants to check training completion or read a policy through Claude can do so within what those permissions allow.

When all three answers are yes, the job matches what the listing describes. The listing page offers an "Add to Claude" link, which opens in a new tab.